**Office hours: a student asks when a Claude API key is still needed**

*Student:* I keep hearing that I can call Claude without a key. Is that right?

*Instructor:* In three situations, yes. CLI sign-in, Workload Identity Federation, and App Attest each hand your code an access token that is short-lived and tied to one workspace. You never create a key, you never copy one, and there is nothing to rotate.

*Student:* My capstone is an iPhone app that summarizes lecture notes.

*Instructor:* Then App Attest is your method. It is meant for iOS and macOS apps, and it reaches Messages and token counting within a single workspace. Check that those two cover what your app does.

*Student:* They do. But I also use a third-party tool whose setup screen has a field labeled "API key."

*Instructor:* A tool that asks for a key gets a Developer API key. That credential also differs in reach. The three token methods stop at one workspace, while a Developer API key can reach one workspace or several.

*Student:* Could the same credential run a script that invites my teammates and reports our usage?

*Instructor:* That is managing the organization, which belongs to Admin API keys and tokens. The four methods we have named, counting the Developer API key, are for calling Claude, such as sending a message. They apply to accounts and organizations in the Claude Console at `platform.claude.com`.